Take a company that wants programmatic Claude usage and cost reports and has both a claude.ai Team plan organization and a Claude Console organization. Only the Console organization is usable for this, because Team plan organizations have no access to the API involved. An individual Console account is no substitute for creating the key, since such an account can't make an Admin API key. These limits come from the Admin API, which contains the legacy Usage and Cost API.